**How to tell that the connection went through**

Both setup commands have been run in a museum ticketing vendor's Azure subscription, and its developer has clicked **I've granted access** in Anthropic's Verification Portal. She now wants proof that Anthropic recognizes the subscription as a linked cloud account.

Granting verification access only prepares the check. The remaining steps happen in the portal:

1. Click **Verify**.
2. Wait for the portal to say that the account is linked.
3. Follow any further prompts that appear.
4. Click **Done**.

The last click opens the page for that account. Its status is the confirmation she is after: a successful link reads **Linked**. A different status, or an error, has its fix on the Linked cloud accounts troubleshooting page. AWS accounts and Google Cloud projects finish with the same **Verify** and **Done** clicks.